**Cleaning `/tmp` and removing things Claude didn't create**

Sweeping a shared scratch or cache directory such as `$TMPDIR` or `/tmp` by age filter, glob, or wildcard, instead of by a specific named path, is stopped by default in a Claude Code auto mode session. Permanently destroying a file that predates the session is stopped too. For a stateful resource Claude didn't create during the session, removal is blocked if you never named it and no narrower deletion rule covers the case. All three decisions belong to the auto mode classifier, the model that reviews actions in your place.